A partnerships manager at a language-learning company is studying how AI customers describe their plans with a model vendor. She wants an example of a company hoping to go beyond using a model as delivered and to shape it for its own product.

Anthropic's customer story about Perplexity, the conversational answer engine, closes with such a statement from infrastructure engineer Aarash Heydari. Heydari said, "We're excited to work with Anthropic to further customize the Claude 3 models to behave in ways that are tailored specifically to our service." Heydari then described the opportunity: "There is immense potential in using Claude as a base model so that we can serve our users in the best possible way." These words expressed an intention at the time of the story and referred to the Claude 3 models.